**Per-chunk timings land beside the request instead of under it**

Tomás feeds each piece of Claude's streamed reply into a captioning display and times every push with his own OpenTelemetry span (one timed step in a trace). He expected those spans to nest under the Claude request, but they sit next to it.

That is how the Claude Python SDK's tracing behaves; it is in beta, so span names and attributes can change between versions. While the read loop's body runs, the SDK's `anthropic.messages.create` span is not the current span, so anything started there becomes its sibling, not its child. To keep the per-chunk work grouped with the request, Tomás wraps the call and the loop in one span of his own, where `tracer` is his OpenTelemetry tracer:

```python
with tracer.start_as_current_span("stream_captions"):
    with client.messages.stream(
        model="claude-sonnet-5-5",
        max_tokens=2000,
        messages=[{"role": "user", "content": "Narrate the opening scene."}],
    ) as stream:
        for text in stream.text_stream:
            with tracer.start_as_current_span("push_chunk"):
                push_to_display(text)  # his own function
```